Mei, a technical writer, opened a draft pull request with half-finished changes to a tutorial. Her colleagues' pull requests in the same repository all show a line saying who still needs to sign off, but hers shows nothing of the kind. She suspects that she set something up wrongly.

The line she's looking for is the **Claude Approvals** check, which Claude Approvals adds to the pull requests that it evaluates and which reports who still has to approve. A pull request can have no such check at all, and being a draft is one reason for that.

Since Mei's pull request is a draft, that status may account for the missing check. Draft status is only one example of a cause, so a pull request that isn't a draft can lack the check too.